**Q: What should my eval setup include before I start a `/claude-api hillclimb` run in Claude Code?**

Two settings decide whether the result of this Claude API skill search can be trusted. First, hold out a split of tasks that the search never reads. Adoption is judged on that split, which catches changes that fit only the tasks the search saw; in Anthropic's test on earlier models, it caught the prompt edits this way. Second, run the baseline several times before the first change. Identical runs of one starting configuration differed by several tasks in Anthropic's measurements. The repeats give the adoption gate, the check that decides whether a change is kept, a noise bar to compare against.